Memory tool prompting on the Claude API offers two optional adjustments. The memory tool lets Claude keep files under `/memories` across conversations. First, a developer can narrow what gets saved with a line such as the one below, replacing `<topic>` with a subject. Second, a developer can reinforce tidiness. That second reminder is needed only if Claude still creates cluttered files, since the tool description already tells Claude to keep the memory directory organized.

```text
Only write down information relevant to <topic> in your memory system.
```